**Refactoring guide: when a tool chain should become a script**

Use this guide when an agent on the Claude API makes tool calls one after another and you are considering programmatic tool calling (PTC), the feature in which Claude writes a script that performs the calls.

**Step 1: count the sequential calls.** Under standard tool use, each call is a full round trip. The result lands in Claude's context, Claude reasons over it, and the next call follows. Reading a profile, then looking up orders, then checking inventory takes three such trips, and latency and tokens grow with each. A recruiting agent that fetches a calendar for each of thirty interviewers in turn takes thirty.

**Step 2: mark which results are used at the end.** Standard tool use puts all thirty calendars into context. The answer needs only the few slots that overlap. This is typical: most intermediate data in a chain is not needed again.

**Step 3: ask whether plain code can do the narrowing.** A PTC script handles tool results with normal control flow. For the calendars:

- a loop visits each interviewer,
- a filter drops busy slots,
- a branch skips anyone who is away that week.

If the narrowing can be written this way, the large results shrink inside the script, ahead of the context window.

**Step 4: decide what the script should output.** With PTC, each tool result goes back to the running code, and Claude receives nothing but the script's final output. List what Claude needs in order to write its answer, such as the candidate slots and the names attached to them, and make that the output.